Sofia in Madrid compares notes with a colleague in Ohio. Both use Claude Code on the Amazon Bedrock Invoke API with no model pinned, yet his sessions start on Claude Opus 5.6 and hers start on Claude Opus 5.5.

On the Invoke API, Claude Code can keep an older model version under a regional prefix, the leading part of an inference profile ID such as `eu.`. With an EU or Asia Pacific prefix, Opus 5.5 remains the default until the account lists Opus 5.6 under a regional prefix. Sonnet 4.5 likewise remains the default until Sonnet 5.6 is listed that way.

If Sofia sees `<model> would run outside your AWS region`, the session is using an older version. Some requests can still go to a `global.` inference profile, so pinning a model ID is how she controls the prefix in terminal sessions.